**If I verify our `eu.example.com` subdomain today, will last month's sign-outs for those people show up in the Compliance API?**

They won't. The Activity Feed begins recording account-level activities, such as `user_logged_out`, at the moment a domain is verified and does not backfill anything earlier. You are right to verify the subdomain separately: each one counts on its own, so a verified `example.com` gives no coverage to addresses on `eu.example.com`. Any other subdomains your members use need the same treatment through the **Verify your domain(s)** step in the Set up single sign-on (SSO) guide. Before verifying, remember that a parent organization requiring SSO extends that requirement to the new domain for the same products.